**My tool-calling agent puts the current time into `system` on every request and tidies up old messages as it goes. A few turns in, I get a 400. Related?**

Quite possibly. On the Claude Messages API, once a request is sent, its `system`, `tools` and messages should stay unchanged for the rest of the conversation. If they change, sending `thinking` blocks back to a model with preserved thinking can return a 400 error. A fresh timestamp in `system` is such a change, and so is rewriting an earlier message.

The tidying has a second problem: during tool use, the `thinking` and `tool_use` blocks in a response must be returned exactly as they came. Freeze what was already sent, and put new information in the next `user` message.